**Default and custom `scopes` in `inferenceGatewayOidc`**

If `scopes` is left unset in the Claude Desktop on 3P `inferenceGatewayOidc` object, the browser sign-in requests `openid profile email offline_access`. Setting your own value changes things in ID-token mode (`bearerTokenType` of `id_token`, the default): the app does not add `offline_access` to scopes that you set. Include it yourself, or users have to sign in again each time the token expires. The parent key is deprecated but keeps working.

```json
"scopes": "openid profile email offline_access"
```